**Q: If someone created their account through Claude, they'll always be able to use Claude to get back in, so I can skip building any other login for them. Correct?**

That assumption can lock people out. With Sign in with Claude (in beta), some people in Claude Enterprise organizations can't sign in with Claude, and this holds even for people who signed up that way earlier. A successful sign-up through Claude therefore doesn't guarantee that the same route works later.

Give every account another way to log in, including accounts that were first created through Claude.